The stream handler in a freight-quote assistant was written for plain chat: it takes every incoming piece and appends it to the message bubble. Now the developer is adding a rate-lookup tool and extended thinking, and he wonders whether he must give up live output and go back to waiting for complete replies from Claude.

He can keep streaming. The Messages API streams responses incrementally with server-sent events, and those streams cover more than prose. A streamed response can include text deltas, tool use deltas and extended thinking deltas, where a delta is one incremental piece of the response.

His handler therefore can't assume that every piece is text for the bubble. It should expect all three kinds and treat each appropriately. Because streamed output can be processed as it arrives, the application can update its interface or perform other tasks in parallel.